**Q: I edited a slide deck on my old computer, exported again and imported it, but Claude Desktop on 3P still shows the earlier version. Shouldn't the import overwrite it?**

It doesn't. An import into Claude Desktop on third-party (3P) doesn't update a design or slide deck that is already on the new device, even if you changed it on the old one. The import's last screen lists these under **Artifacts already on this computer**. To replace the deck, delete it under **Artifacts** on the new device, then import the same file again. Check the deck before you delete it, because the delete also removes its comments and any changes that you made on the new device.